Priya administers an outbound proxy at a publishing company, and the proxy strips any request header that is not on her list. A development team asks her to let through the call that files away finished Claude Managed Agents sessions, and she needs to know which Anthropic-specific headers it may carry.

The call is Archive Session, a beta endpoint of the Claude API at `POST /v1/sessions/{session_id}/archive`. It lists three headers, each marked optional:

- `anthropic-version`, a string
- `anthropic-beta`, an array of AnthropicBeta values
- `anthropic-workspace-id`, a string

Priya adds all three names to her list. Authentication headers come on top of these: the Claude API example sends `Authorization: Bearer $ANTHROPIC_API_KEY`. The Claude API example also sets `anthropic-version` and `anthropic-beta`, while `anthropic-workspace-id` appears in the example for Claude Platform on AWS.